**Q: My understanding is that recent Zoom web SDK versions turn on 1080p by default. Correct?**

A: No. The option that is on by default gives 720p. According to the Zoom plugin's zoom-meeting-sdk-web skill, `ZoomMtg.init()` in Client View, the full-page form of the Zoom Meeting SDK for Web, has two HD options. `enableHD` enables 720p and defaults to true for version 2.8.0 and later. `enableFullHD` enables 1080p for webinars and defaults to false. HD video requires SharedArrayBuffer in both cases.

A related cross-origin option, `disableCORP`, is meant for development without COOP/COEP headers. The skill's quick start sets it so that SharedArrayBuffer is auto-detected:

```javascript
ZoomMtg.init({
  leaveUrl: 'https://yoursite.com/meeting-ended',
  disableCORP: !window.crossOriginIsolated,
});
```